A desktop note-taking app connects to many MCP (Model Context Protocol) servers. Its developer, Mateo, always sends a hosted HTTPS URL as the client's identifier, and he has no way of knowing in advance whether a given authorization server accepts that.

His approach is called Client ID Metadata Documents: the `client_id` is a URL to a JSON document describing the client. The MCP specification, version `2026-07-28`, says clients SHOULD check whether the authorization server supports it by looking for `client_id_metadata_document_supported` in the OAuth Authorization Server metadata.

When the capability is unavailable, Mateo's app MAY fall back to one of two other mechanisms. Pre-registration uses static client credentials for that authorization server. Dynamic Client Registration obtains a client ID without user interaction; it is deprecated as of `2026-07-28` but remains available for authorization servers that lack Client ID Metadata Document support.